Jonas maintains a community choir's website by hand, with plain HTML and script tags and no build step. He loaded Zoom's video script, copied a snippet starting with `ZoomVideo.createClient()`, and found that no `ZoomVideo` existed on his page.

The name differs by installation route. When the Zoom Video SDK for Web is loaded from the CDN without a bundler, the global it exports is `WebVideoSDK`, not `ZoomVideo`. The Zoom plugin in anthropics/knowledge-work-plugins adds that the `.default` property must be used. One assignment makes the rest of the snippet work as written:

```javascript
const ZoomVideo = WebVideoSDK.default;
const client = ZoomVideo.createClient();

await client.init('en-US', 'Global', { patchJsMedia: true });
await client.join(topic, signature, userName, password);
```

Assigning `WebVideoSDK` alone is not enough; Jonas has to keep `.default` on the end.